# Design note: a human reviewer as a custom tool in Claude Managed Agents

**Goal.** A fraud-review agent on Claude Managed Agents should hand risky transactions to a person and continue after the verdict. This note describes how the Claude Cookbook's MongoDB Atlas example does it with the Python SDK.

**Approach.** A session already pauses at `requires_action` whenever the agent calls a custom tool, and it waits for the application's result. The example reuses that pause as its human gate by defining a custom tool named `escalate`. The application's loop then has two routes:

```python
if call.name == "escalate":
    result = {"human_decision": resolver(call.input)}
else:
    handler = handlers.get(call.name)
    result = (
        handler(call.input) if handler else {"error": f"unknown tool {call.name}"}
    )
```

Data tools go to `handlers`, functions that query MongoDB Atlas with `pymongo` inside the application's process, which is also where the database credential stays. An `escalate` call goes to `resolver`, a function that obtains a verdict. The agent receives that verdict as an ordinary tool result, `{"human_decision": ...}`.

**Two resolver modes.** By default the resolver prints the transaction ID, the agent's recommendation and its reason, then prompts the person inline to approve or reject. CI runs unattended, so an `AUTO_APPROVE` flag substitutes a deterministic stand-in reviewer. The stand-in agrees with the agent's recommendation, with one deliberate exception: for IDs in `OVERRIDE_IDS = {"txn-review-struct"}` it returns the opposite verdict. An automated run thus still contains a case where the human decision differs from the agent's.

**Consequence.** Switching modes changes only how the resolver reaches its verdict. The tool definitions and the loop stay the same.